Metadata mirroring is an optional ability of transport bindings in Model Context Protocol (MCP) revision 2026-07-28. A binding, which is the layer that frames and delivers messages, MAY copy selected message-body fields into envelope metadata; Streamable HTTP does so with HTTP headers. The copies do not become authoritative, because the body remains the source of truth. A binding that mirrors metadata also defines how mismatches between the envelope and the body are rejected.